**The Kotlin MCP weather server and its protocol version**

The Kotlin version of the Model Context Protocol (MCP) "Build an MCP server" weather tutorial speaks MCP protocol version 2025-11-25. That is the version supported by the latest stable release of the MCP Kotlin SDK. The choice decides which clients can reach the server. Any MCP client that also supports 2025-11-25 is able to connect to it. A client that supports only protocol version 2026-07-28 is not able to connect.